A solo developer has just installed a library that should feed live meeting audio to her note-taking server, and she wants to know which credentials it needs before it can authenticate. The library is the SDK for Zoom Realtime Media Streams (RTMS), Zoom's service for live meeting media. The `zoom-rtms` skill in the partner-built Zoom plugin (anthropics/knowledge-work-plugins) lists two environment variables as required for authentication: `ZM_RTMS_CLIENT`, which holds the Zoom OAuth Client ID, and `ZM_RTMS_SECRET`, which holds the Zoom OAuth Client Secret.

```bash
# Required - Authentication
ZM_RTMS_CLIENT=your_client_id          # Zoom OAuth Client ID
ZM_RTMS_SECRET=your_client_secret      # Zoom OAuth Client Secret
```

These two are the only RTMS SDK variables that the skill marks as required; the webhook server and logging variables are optional. She sets both, using her app's Client ID and Client Secret in place of the placeholders.